# Reference Table: Cache-Preserving Ways to Change a Running Claude API Conversation

Prompt caching depends on the start of a request matching what was cached earlier. Many mid-conversation adjustments have a form that leaves that prefix intact, while others do not and need careful timing.

| Goal | Breaks the cache | Keeps the prefix |
|---|---|---|
| Add or revise instructions | Editing `system` | A `role: "system"` message inside `messages` |
| Offer or withdraw a tool | Editing `tools` | `tool_addition` / `tool_removal` blocks |
| Give a temporary nudge | Dynamic text above a breakpoint | A turn-scoped reminder using `clear_at` |
| Adjust effort | Changing top-level `effort` | A per-message effort change, where accepted |
| State effort explicitly | Not a breaker when the value is the model's default | Same as omitting it |

**Conditions.** The three append-only forms are available on some models and not others, so check yours. A per-message effort change works only when the model and the `thinking` setting in the request both accept it. If either does not, the API returns a 400.

**Other breakers to audit.** Treat a change to `thinking` as starting the cache over. Setting or changing a structured-output format, switching `speed`, modifying a task budget mid-task and each context-editing pass also break it. When the API drops a thinking block, the messages cache changes from that block forward. Moving to another model loses the cache because each model has its own.

**When a model or top-level `effort` change is wanted anyway.** Schedule it at a moment when the cache breaks regardless. One such moment is the boundary between conversations. The other is the first request following a compaction. The request that triggers the compaction is the wrong place.